The ski resort's lift-status server has been reachable from claude.ai since an early trial last season. Now its developer wants to redeploy everything on Kubernetes with Helm, and he can't tell whether the old connection counts as a current one.

That connection is an MCP tunnel in Claude Enterprise, and its page in claude.ai answers the question. A research preview tunnel shows one of three signs:

* a **Beta** badge
* **Beta token**
* no **Connect tokens** section at all

Any one of them is enough. On the resort's tunnel page, the **Connect tokens** section is missing, so the tunnel dates from the research preview. Such a tunnel has its own upgrade path, "Upgrading from research preview", and the developer should read it first, before he starts the Helm setup.